# Worked Example: Tracking a Contract Review in Claude Managed Agents

A developer uses the Python SDK to ask an agent which contracts have a change-of-control clause. The agent starts a workflow run, the background execution of a program that it wrote to coordinate many agents. Workflow runs are in beta (header `managed-agents-2026-04-01`) on the Claude API, Claude Platform on AWS, and Claude Models on Google Cloud (Anthropic managed).

**Starting.** The stream is opened before the message goes out, and the loop then branches on `event.type`:

```python
with client.beta.sessions.events.stream(session_id) as stream:
    client.beta.sessions.events.send(session_id, events=[{
        "type": "user.message",
        "content": [{"type": "text", "text": "Which contracts in /contracts have a change-of-control clause?"}],
    }])
    for event in stream:
        print(event.type)
```

**Run created.** On `workflow_run.created`, the client adds `event.workflow_run_id` to a dictionary of open runs. It saves each name in `event.phases` under the pair of run ID and `phase.id`.

**Phase begins.** On `workflow_run.phase_started`, it looks up `event.workflow_run_phase_id` and shows "Read the contracts". An unknown ID would be shown as is.

**Tool call.** An `agent.custom_tool_use` event appears while the session is `running`. The client responds right away, since a run's thread can be blocked on it without any idle. Here `event.evaluated_permission` is `ask`, so the client first sends `{"type": "user.tool_confirmation", "tool_use_id": event.id, "result": "allow"}` after a person approves. It then runs the tool and sends `{"type": "user.custom_tool_result", "custom_tool_use_id": event.id, "content": [{"type": "text", "text": result}]}`. With `allow` it would have run the tool directly. A `"deny"` decision, or any other permission value, would mean not running it.

**Run ends.** On `workflow_run.status_ended`, the client pops the run and reads `event.result.type`, which is `completed`. It keeps listening, because reading that result can lead the agent to begin a second run. The dictionary is checked again when `session.status_idle` arrives with `end_turn`.